The team behind a greenhouse controller already had JSON Schemas for its valve commands, so it reused them to define tools for Claude in TypeScript. One day the watering function received no zone name, although the schema listed that field.

The cause is the helper that the team chose. The beta tool runner in the Claude TypeScript SDK (`client.beta.messages.toolRunner`, which calls tools on the app's behalf) does not validate a `betaTool()` JSON Schema tool at runtime. The tool's `run` function has to check its own input before acting:

```typescript
const run = async (input: any) => {
  if (typeof input.zone !== "string") {
    return "Invalid input: zone must be a string";
  }
  return openValve(input.zone); // the app's own function
};
```

The alternative is to define the tool with `betaZodTool`. For that kind of tool, the runner validates each input against the Zod schema before `run` is called.